**A joining method that can add paid seats**

A Claude organization's paid seat count can grow automatically when people keep joining by link after every purchased seat is taken, because each such joiner can add a paid seat. Team admins should know that this joining method is enabled by default on their plan, whereas Enterprise starts with it disabled, and organizations using SSO can't use it. The feature is the invite link, and its setting sits in Organization settings > Organization and access.